The Claude Developer Platform lets universities build AI directly into their own research tools, course platforms or campus systems. According to Anthropic's higher education page, the Claude API (application programming interface) gives faculty developers and university IT teams access to integrate Claude into custom applications and into existing workflows.